**Our own employees use a vendor's coding tool that calls Claude. Since it's our staff typing, our exemption gives them Cyber Verification Program access there, doesn't it?**

Not if the tool sends its requests from the vendor's account. A data retention exemption is Anthropic's authorization to use Claude Fable or Claude Mythos models under Legacy ZDR. At this time, for the Cyber Verification Program, that exemption doesn't extend to requests a third-party product sends from its vendor's account. The fact that your staff are the users changes nothing, and a coding tool is exactly the kind of product this applies to. What you need to find out is whose account the tool's requests come from.